A still-valid Claude Code login could be lost on a network filesystem that had filled up, in releases earlier than v2.1.318. The loss happened during the save of the login file: Claude Code could leave an empty file in place of the working stored login. Someone on one of those older versions, with a configuration directory on a full network filesystem, then saw subsequent commands answer with the message `Not logged in`.